**Q: We all use Claude Code at work. Can the person at the next desk pull up my conversations? And is it any different for cloud sessions?**

Local sessions are stored on your machine, per project directory, and teammates can't open them unless you share them. When you do want to pass a conversation along, `/export` writes it to a file. Keep in mind that your company may be able to review your sessions, so closed to teammates doesn't mean closed to your employer.

Cloud sessions can be different. A Claude Code cloud session that is set to Team visibility, or one that was started from Slack, can be visible to other members of your organization.